The prefill validation error is how the Claude API refuses a request whose last message is a prefilled assistant message. It applies to Claude 4.6 and later models and to Claude Mythos Preview. The HTTP status is 400, and the response body looks like this:

```json
{
  "type": "error",
  "error": {
    "type": "invalid_request_error",
    "message": "This model does not support assistant message prefill. The conversation must end with a user message."
  }
}
```

The top-level `type` is `"error"`, while the nested `error.type` is `invalid_request_error`. The message names the requirement directly: on these models, the final turn has to come from the user.